**Q: Our assay is too slow today, but the methods keep getting better. Am I right that the Bio-Research plugin's risk skill treats that kind of assumption as something that can shift?**

Yes. Assay throughput is a Type B assumption in the Risk Assessment and Assumption Analysis skill of Anthropic's Bio-Research plugin. Type B assumptions are about technical capability, meaning whether the technology can do what the project needs, and the skill stresses that they can change during a project as methods improve. Besides sufficient throughput, its examples are that a specific cell type can be isolated, that sequencing will generate high-quality data, that computational analysis can distinguish signal from noise, and that gene editing will work in the system. Type A assumptions, about biological reality, do not change.